**An older session can't get a new sandbox after Secret edits were refused**

A self-hosted Claude Managed Agents session on GKE can be left unable to get a new sandbox once its sandbox from before the Agent Sandbox `v1beta1` migration is deleted. The risk exists where an admission policy blocked the owner-reference patches on Secrets. The workaround there is to shorten the resource list in the patch loop from `pvc,secrets,pods,services` to `pvc,pods,services`, which leaves cleanup to the operator. Each time one of those pre-migration sandboxes is deleted, also remove every Secret whose name begins with `<sandbox-name>-nonce`.